A mobile developer is writing the code that displays a research agent's answer as it arrives. She needs to know how to recognize new content, the end of an answer and a failure. The hosted research agent in Anthropic's claude-cookbooks repository (`claude_agent_sdk/hosting/`) replies to `POST /sessions/{session_id}/messages` with a `text/event-stream` that has three event types:

```
event: message  — data is a serialized SDK message
                  (SystemMessage | AssistantMessage | ResultMessage)
event: done     — turn complete
event: error    — data is {"message": "..."}
```

Her parser branches on the event name. A `message` event carries a serialized Claude Agent SDK message, which is a SystemMessage, an AssistantMessage or a ResultMessage. A `done` event tells her the turn is complete. An `error` event carries an object whose `message` field holds the text she can show or log.